Checking the `write` tool settings of a Managed Agents agent on Amazon Bedrock from Terraform involves only two read-only values. A boolean is reported as `enabled`, and the permission policy that applies to tool execution is reported as `permission_policy`. In the Anthropic Terraform provider, both belong to the `anthropic_beta_bedrock_agent` data source, and they sit together in the `write` block of the `agent_toolset_20260401` configs.

```text
tools.agent_toolset_20260401.configs.write.enabled
tools.agent_toolset_20260401.configs.write.permission_policy
```